In Python code that removes a Claude Tag Bundle from Slack, the attachment's ID comes first and the Bundle's ID is passed by name. A Bundle is a named set of access for Claude; each attachment to a channel or workspace is a Bundle target, and only the one named gets removed. The Enterprise Admin API key needs `write:claude_tag`, and the API is a beta restricted to Claude Enterprise organizations. The method that performs the detach is `bundles.targets.delete`:

```python
client = anthropic.Anthropic()

target_id = "btgt_011CZkZpBv9yQd6wKhAr8MnU1CZkZwPd5fSj8tMxUr3ZcH"

client.beta.organization.claude_tag.bundles.targets.delete(
    target_id,
    bundle_id="capp_011CZkZjLP1cWxj5EtMmdgbq",
)
```